# Anatomy of a computer tool use block in the Claude API beta

The beta Messages reference of the Claude API describes a computer toolset, a group of mouse and keyboard actions. Its actions have their own tool use block types, such as `BetaComputerDoubleClickToolUseBlock`, `BetaComputerHoldKeyToolUseBlock`, `BetaComputerKeyToolUseBlock` and `BetaComputerLeftClickDragToolUseBlock`. These blocks are built on the same six fields.

Two fields hold the same value in every block: `type` is `"tool_use"` and `toolset_name` is `"computer"`. The `id` is a string that matches the pattern `^[a-zA-Z0-9_-]+$`. The `name` gives the action, and `input` is an object specific to that action. The last field, `caller`, is optional. Its type is `BetaToolUseCaller`, and it records which party invoked the tool call: the model directly, or a server tool acting on the model's behalf.

Two mouse actions show how `name` and `input` go together. A block named `"double_click"` carries a `BetaComputerDoubleClickInput`, which double-clicks the left mouse button at a specified (x, y) pixel coordinate. When `coordinate` is omitted, the double-click happens at the current cursor position. A block named `"left_click_drag"` carries a `BetaComputerLeftClickDragInput`, which names two points: the cursor is clicked and dragged from `start_coordinate` to `coordinate`.

Alongside the input and block types, the reference defines a third kind of object, which holds the config overrides for one action. `BetaComputerLeftClickDragConfig` plays that role for `left_click_drag`, `BetaComputerLeftClickConfig` for `left_click`, `BetaComputerKeyConfig` for `key` and `BetaComputerHoldKeyConfig` for `hold_key`.